Error monitoring stayed green the week a moving company switched its quote agent from Claude Sonnet 5 to Claude Opus 5.6. Customers were the ones who noticed that the running commentary about distances and van sizes had mostly gone quiet.

This loss raises no error, so alerts can't catch it. Claude Sonnet 5, like Claude Opus 5, 4.8, 4.7, 4.6, 4.5 and 4.1, returns all text between tool calls in `text` blocks. Claude Sonnet 5.5 with the `between_tools` thinking type returns a summary in each progress update. Interfaces built on any of these can be affected. Claude Opus 5.6 hides progress updates, meaning text between tool calls longer than a sentence or two, because its `thinking` blocks are empty by default.

Check the interface by eye after migrating. To get summaries back, set `display` in `thinking` to `"summarized"`, or to `"updates"` (beta, with the `thinking-display-updates-2026-08-18` header).